**Can I freeze a workspace's data by turning off its key for a month?**

My thinking: if Anthropic can't decrypt it, the retention clock must stop too.

**Answer:** The clock doesn't stop. Retention periods on Claude Platform keep running while a workspace's customer-managed key (CMEK), the encryption key you hold in your own key management service, is revoked or disabled. A month with the key off counts as a month of retention, even if you re-enable the key afterward. Turning it off also costs you traffic: if the key has taken effect, requests can keep succeeding for up to an hour and then fail. Organizations get CMEK through Enterprise Frontier Safeguards (in beta) or Enterprise Data Controls.